# Why sequence matters: four repairs with a required order

Several repairs in self-hosted Claude Managed Agents depend on doing steps in a fixed order.

**Encrypt before redeploying.** When a Docker Compose rollback logs `no encryption key is configured`, the old release needs the key added during the upgrade. Copy the `CMA_STORE__CREDENTIALS_ENCRYPTION_KEY` line from the new `.env` to the old one, run `docker compose down` in the old directory, start the server and run its `reseal` command in the new directory, and redeploy the old release last. A server with a key can't use unencrypted secrets, so `reseal` comes first.

**Read before deleting.** After a restore on Kubernetes, `helm upgrade` can fail with servers ready, because a Job checks each environment's key against the database and a key created after the backup isn't there. Set `$server` to the server's Deployment name in a second terminal, rerun the server's `helm upgrade`, and read the log while it waits, using a name from `environments` in the server values file:

```bash
kubectl -n cma-server logs job/$server-environment-<environment-name>
```

Only `Secret {namespace}/{name} records key {key}` justifies `kubectl -n <namespace> delete secret <name>`. One more `helm upgrade` then recreates the Secret with a new key. For other errors, keep the Secret and fix the error.

**Retry before replacing.** A session continues without the tools of an unreachable MCP server. Fix the connection or authentication failure, then send a message, since most failed connections are retried each turn. Start a new session only if the tools stay missing, as some failures are never retried.

**Check events before the image.** For a missing repository, a `session.error` event names the cause of a failed clone. With no error, confirm that a custom sandbox image runs `cma-with-repositories`, which clones repositories, before the worker that runs tools.